**How to manage federation issuers in the Claude API**

Federation issuers are one of the resources that the Claude API provides for workload identity federation (WIF). These steps cover obtaining a credential and then calling each issuer endpoint.

**1. Obtain a token.** Issuer endpoints need an OAuth access token with the `org:admin` scope, and they do not accept Admin API keys. One way to get the token is this command:

```
ant auth login --scope org:admin
```

The other way is to obtain it from a workload identity federation rule.

**2. Create an issuer.** Send a POST request to the collection path.

```
POST /v1/organizations/federation_issuers
```

**3. List the issuers.** Keep the path and switch the method to GET.

```
GET /v1/organizations/federation_issuers
```

**4. Read one issuer.** Append its identifier, `federation_issuer_id`, to the path.

```
GET /v1/organizations/federation_issuers/{federation_issuer_id}
```

**5. Change that issuer.** An update is a POST request to the same single-issuer path.

```
POST /v1/organizations/federation_issuers/{federation_issuer_id}
```

**6. Archive it.** Add `/archive` after the identifier and send a POST request.

```
POST /v1/organizations/federation_issuers/{federation_issuer_id}/archive
```

Federation rules, a separate resource, are archived in the same manner, with `POST /v1/organizations/federation_rules/{federation_rule_id}/archive`. The token from step 1 is required for steps 2 through 6 and for archiving a rule as well.